A bookkeeper at a small crypto fund sees that a month of transfers in one token has no dollar price attached, and fixing them one at a time would take all afternoon. She uses the TRES Finance plugin for Claude Code, and its tres-cost-basis skill covers this case with the `bulkFiatEdit` GraphQL mutation. The mutation overrides the fiat unit price of an asset across a date range. It is useful for fixing MISSING_FIAT issues, where a sub-transaction has no fiat price, and for correcting OTC prices.

One call can write fiat values to many sub-transactions, so the skill tells Claude to always confirm the parameters with the user before executing. She would review values such as these before anything is written:

```json
{
  "assetClassId": 42,
  "currency": "USD",
  "startDate": "2024-01-01",
  "endDate": "2024-01-31",
  "unitPrice": 1.0,
  "updateExistingFiat": false
}
```